**An older helper in our repo breaks out of the tool loop when it sees `pause_turn`, and its comment says the runner can't continue from there. Still true?**

The comment is out of date if you run `@anthropic-ai/sdk` 0.121.0 or later. From that release, the Claude TypeScript SDK's beta tool runner (`client.beta.messages.toolRunner`) resumes `pause_turn` itself.

For a streamed turn that carries a tool call, `pause_turn` sits alongside `tool_use` as one of the two `stop_reason` values that let the loop continue. Write the guard so that both are exempt:

```typescript
const message = await messageStream.finalMessage();
const hasToolUse = message.content.some((b) => b.type === "tool_use");
if (hasToolUse && message.stop_reason !== "tool_use" && message.stop_reason !== "pause_turn") break;
```

Confirm your installed version before deleting the helper's branch, and keep stopping on `refusal` and `schema_enforcement_failed`.